What the user sees at the end of a run depends on which of two modes was chosen. After a Research Only run, the closing output points to the research summary and offers the option of going on to a full protocol. A Full Protocol run closes with where the protocol file is and what to do next. A reminder of the disclaimers is part of the ending too. Claude receives these instructions from the clinical-trial-protocol-skill in the anthropics/life-sciences GitHub repository.